**Q: Weird one. My MCP server's task replies work on my machine, but a teammate with an older Claude Code gets `Unsupported result type`. I skip the timestamps and send `pollIntervalMs: null`. Related?**

Very likely. Claude Code v2.1.317 and later accept a task answer to `tools/call` that omits `createdAt`, `lastUpdatedAt`, or `ttlMs`, or that sets `pollIntervalMs` to `null`. Before v2.1.317, any of those made the call fail with the `Unsupported result type` error.

To cover both old and new versions, make two changes. Always include `createdAt`, `lastUpdatedAt`, and `ttlMs`, the three fields the MCP tasks extension requires (`ttlMs` may be `null`). Then send `pollIntervalMs` as a number, such as `10000`, or leave the field out entirely instead of sending `null`.